**A rejected `strict` field reaches the Claude Code developer**

Claude Code's automatic retries don't rescue a request whose upstream provider refuses `strict`, or any beta tool field apart from `defer_loading`. The LLM gateway may first log a second attempt with the tool search fields removed, but the `400` is still shown to the developer in the end. To keep such fields out of tool schemas altogether, gateway operators have developers set `CLAUDE_CODE_DISABLE_EXPERIMENTAL_BETAS` to `1`.